**Q: Some of our machines can't reach `downloads.claude.ai`, and all of them run endpoint security tools. Does that rule out Claude Desktop with our own inference provider?**

Neither rules it out, but each needs a step in your rollout. Claude Desktop on third-party (3P), the standard app plus a managed configuration that activates third-party inference mode, has an offline installation path for devices that can't reach `downloads.claude.ai`. On Linux (beta), there is a separate procedure for updating the offline package. On managed Windows devices, deploy the offline installer or the `.msix` package, and tell users not to run Claude Setup. Separately, if devices run binary-authorization or EDR software, certain Claude Desktop programs need to be allowed in those tools.